To react when an embedded Zoom meeting ends, an app can check for the state 'Closed'; the states 'Connected' and 'Reconnecting' mark a joined meeting and a reconnection in progress. In the Zoom plugin's Embed Meetings guide, these three are the cases its example handles. They arrive as the `state` field of the payload delivered to a Zoom Meeting SDK listener for 'connection-change'.

```javascript
client.on('connection-change', (payload) => {
  const { state } = payload;
  if (state === 'Closed') {
    handleMeetingEnd();
  }
});
```